Self-hosted sandboxes, an option in Claude Managed Agents, move tool execution and the sandbox filesystem onto infrastructure the customer controls. They do not relocate everything a session uses. When memory stores are attached, Anthropic continues to store their contents and copies those contents to the customer's sandbox for the session.